**Q: I've managed analysts for years and always read their work before it goes out. I assume the same applies to what Claude Cowork produces?**

It does. Anthropic's Claude Cowork Product Guide says, "Claude Cowork accelerates your work; it doesn't replace your judgment." Under the heading of reviewing before you ship, it tells users to read what Claude Cowork produces before sending it, publishing it or acting on it. It singles out four kinds of content for particular care: numbers, names, citations, and anything with financial implications. A board update that pulls metrics from a KPI sheet, for instance, contains numbers and so falls among the outputs to read especially closely.